The MDN Claude Connector, listed in the Claude marketplace as MDN, comes with three tools. Their names are `get-compat`, `get-doc` and `search`. These tools belong to the official connector that, according to its listing, gives up-to-date search and retrieval of MDN's web platform documentation and Browser Compatibility Data.